**Recommended devcontainer config for Claude Code?**

For most setups, the README of the `claude-code` Dev Container Feature (anthropics/devcontainer-features on GitHub) recommends explicitly adding two features to `devcontainer.json`, the Node.js feature and the Claude Code feature:

```json
"features": {
    "ghcr.io/devcontainers/features/node:1": {},
    "ghcr.io/anthropics/devcontainer-features/claude-code:1": {}
}
```

The first entry, `ghcr.io/devcontainers/features/node:1`, is the Node.js feature, and adding it is one of the documented ways to meet the Claude Code feature's requirement for Node.js and npm. The second entry installs the Claude Code CLI globally in the container. Both are given an empty object as their value.